# Review comments on a nightly job that approves spend limit increases

A Claude Enterprise team submitted this Python SDK draft of a scheduled job for the Spend Limits API. An increase request is a member's request for a higher spend limit. The team intends to grant a $750 cap, and its own chat bot tells requesters the outcome.

```python
import anthropic

client = anthropic.Anthropic()

increase_requests = client.beta.organization.spend_limits.increase_requests.list(
    status=["pending"], limit=100
)

for increase_request in increase_requests:
    client.beta.organization.spend_limits.increase_requests.approve(
        increase_request.id, amount="750"
    )
```

**Keep the listing call.** Filtering on `status=["pending"]` returns the requests that still need a decision.

**The policy step is missing.** A review job fetches pending requests, applies the organization's approval policy, and then resolves each request. This draft approves everything. One reasonable policy approves automatically when the member's current `amount` is below a threshold and sends larger caps to a person. No extra call is needed: each request includes `actor.user_id` and a live `spend_summary` with the current effective `amount` and `period_to_date_spend`.

**The amount is wrong by a factor of 100.** Money on this API, as on the Usage and Cost Analytics API, is a decimal string in minor units such as cents. In USD, `"750"` is $7.50, and $750 is `"75000"`.

**Suppress the notification.** Because the bot informs the requester, pass `suppress_notification=True`:

```python
increase_request = client.beta.organization.spend_limits.increase_requests.approve(
    "slir_01AbCdEfGhIjKlMnOpQrSt", amount="75000", suppress_notification=True
)
```

**Add a denial path.** Approval requires the administrator to supply the new cap. To reject a request, call the deny endpoint with the same request ID, and pass the same flag there. The Enterprise Admin API key needs `read:spend_limits` to list and `write:spend_limits` to approve or deny.